An AI agent that reads untrusted content may encounter instructions an attacker has hidden there, and may obey the attacker and not its user. How exposed the agent is depends on the robustness of the underlying model's defenses. Jason Clinton, Anthropic's Deputy CISO, reports in "Zero risk isn't the job: a CISO's guide to agentic AI" that models are becoming meaningfully more resistant and that success rates continue to drop without reaching zero. The name for this attack is prompt injection.